# Annotated log: four runs of a plugin release pipeline

This log comes from a team's own pipeline, which uploads builds through the Claude Platform Plugins API and promotes a build after its content scan reads `pass` or `warn`. The plugin is pinned, so members keep the served version until another is chosen.

```text
run 1  build A uploaded, version ID saved
run 1  scan: processing at 15 min limit, stopping
run 2  upload skipped, checking saved ID
run 2  scan: completed / fail
run 3  files changed, build B uploaded, version ID saved
run 3  scan: completed / unknown
run 4  build C uploaded, scan: completed / pass, promoted
run 4  checks on builds A and B stopped
```

**Run 1.** The 15 minutes are a limit that the team chose. On reaching it, the pipeline stops without uploading the same files again. If the scan had stayed `processing` after the limit was reached several times, the team would have contacted support.

**Run 2.** With the saved ID, the run skips the upload and starts at the step that checks the new version's scan. The read shows a different result, so the pipeline acts on `fail`.

**Run 3.** For `fail`, `reason` gives the main concern. The team changed the files; the alternative was to allow the failed scan in claude.ai. The upload went out as the next build, which is how every further upload at this stage is made.

**Run 4.** An `unknown` result calls for storing a new version. Had build C also read `unknown` with nothing left to change in the files, support would have been the next stop. A blocked build does not prevent later builds, and its checks end once a later one is promoted.